**I'm new to administering a Claude API organization. Is there a way to see, person by person, what cap actually applies to them and how much they've used so far?**

Yes. The beta endpoint List Effective Spend Limits in the Claude API does this:

```
GET /v1/organizations/spend_limits/effective
```

It lists each member's effective spend limit along with that member's period-to-date spend, meaning what they have spent so far in the current period. Each per-member row of this effective-limit report is a `BetaSpendSummary` object. It is a separate endpoint from `GET /v1/organizations/spend_limits`, which lists the organization's spend limits themselves.